`extraKnownMarketplaces` is a Claude Code setting in which user or managed settings declare plugin marketplaces. It matters after you delete the marketplace registry, `~/.claude/plugins/known_marketplaces.json`, or replace its contents with `{}`: Claude Code re-registers the marketplaces that your user or managed settings declare there. The re-registration happens the next time you start Claude Code, on the condition that you start it in a folder you've trusted.